**`available_tools_limit_exceeded`: all four triggers**

`available_tools_limit_exceeded` accompanies a 400 error, in `error.details.error_code`, when a Claude Messages API request using inline tool definitions (beta header `inline-tools-2026-09-15`) crosses any one of these limits:

- Deferred tools available after any message number more than 10,000.
- Tools defined after the first user message, and available after any message, number more than 10,000.
- Definitions sent after the first user message that remain available after any message add up to more than 4 MB (4,194,304 bytes).
- The rendered tool text exceeds 4 MB (4,194,304 bytes).